**Commands execute on my own server, so what they print shouldn't count toward Claude API tokens. Or am I missing something?**

Execution is local, but whatever you return to Claude in a `tool_result` block consumes tokens. With the Claude bash tool, three things add to usage beyond the tool definition:

- Command output, both stdout and stderr
- Error messages
- Large file contents

The definition itself adds 325 input tokens on Claude 4.7 and later models and Claude Mythos Preview, or 244 on Claude 4.6 and earlier models, plus the per-model tool use system prompt that applies when any tool is present. Truncate large outputs in your application before returning them, because the API does not shorten tool results and rejects an oversized request.